**Q: I want every table in my database readable as an MCP resource. Please tell me I don't have to register each one by hand.**

You don't. The Model Context Protocol (MCP) supports dynamic resources through RFC 6570 URI templates, which let one registration serve many URIs. A template puts a variable in braces, so `db://{table}` stands for a whole family of tables, and `file:///{path}` stands for files by path.

The `resources-and-prompts.md` reference of the `build-mcp-server` skill (in the `mcp-server-dev` plugin, anthropics/claude-plugins-official) names the resource template as the feature to use for exposing a dynamic family of things. A static resource, by contrast, is tied to one fixed URI such as `config://app/settings`.